**Finding out which extensions an MCP server supports on `2026-07-28`**

To see whether a Model Context Protocol (MCP) server supports an extension on protocol version `2026-07-28` or newer, a client looks for the extension's identifier in the server's capabilities:

```json
"capabilities": {
  "tools": {},
  "extensions": {
    "io.modelcontextprotocol/ui": {}
  }
}
```

In an example result, this block sits beside `resultType` (`"complete"`), `supportedVersions` (`["2026-07-28"]`), `ttlMs` (`3600000`), `cacheScope` (`"public"`) and `_meta["io.modelcontextprotocol/serverInfo"]`. The message that carries all of it is the response to `server/discover`, at the path `result.capabilities.extensions`.